A travel agent plans to send Claude to a string of unfamiliar hotel sites to compare room details. A coworker asks her whether a web page could contain text that tells Claude to do something else entirely.

That kind of attack is called prompt injection: instructions hidden in a page try to redirect Claude away from the user's task. Anthropic says that Claude Cowork's built-in browser, the one that opens in the Claude desktop app when a task needs a website, carries the same prompt injection risks as any AI agent that acts in a browser.

Being separate from her own browser doesn't exempt it, since Claude still reads the pages it visits. Anthropic says its safeguards meaningfully reduce the risk but can't eliminate it, and it recommends starting on sites the user trusts.